**Why a generated web app can look generic**

A web application generated through the Claude API may come out looking generic when the request says nothing about design. Users have a name for this outcome: the "AI slop" aesthetic, meaning the look created by the generic patterns that models can default to without guidance. It can happen even with Claude Opus 4.5 and Claude Opus 4.6, two models that handle complex, real-world web applications and are strong at frontend design. Design guidance in the prompt is what steers them away from those defaults.